A finance analyst is tired of explaining why the figure an AI assistant gave her director differs from the one on the dashboard. She asks the data team how to make the two agree.

Anthropic's answer for its own agent appears in the warehouse skill skeleton from its June 3, 2026 article "How Anthropic enables self-service data analytics with Claude." The skeleton makes the governed semantic layer, where the company's measures and dimensions are defined, the "mandatory default path" for every data question. Its stated reason is that this layer gives the same numbers as the BI tool, with joins, grain and filters baked in. Raw SQL written from the reference docs remains available, but only as the fallback. The skeleton permits it only after the semantic-layer path is shown not to cover the ask.